**Publishing instructions and a logo together**

A developer of a slide-generation tool keeps a folder with written brand instructions and a PNG logo, and wants it published from the same Terraform configuration as the agents that use it.

The Anthropic Terraform provider's `anthropic_skill` resource publishes a folder of files as a skill. Each file gets a `file` block with `path`, its location inside the skill, plus exactly one of two arguments. `source` points to a file on disk and accepts binary files, so it fits the logo. `content` holds text typed directly in the configuration, handy for a short note. These blocks go inside the resource:

```hcl
file {
  path   = "brand-kit/SKILL.md"
  source = "files/SKILL.md"
}

file {
  path   = "brand-kit/logo.png"
  source = "files/logo.png"
}

file {
  path    = "brand-kit/colors.txt"
  content = "Headlines use navy."
}
```

A block can't set both `source` and `content`.